Reviewing the result is the last step in delegating a task to Claude Tag, where Claude delivers work in a workspace thread. The user reviews the work before using it and looks more closely when more is at stake. With verification built into the request, the user can follow the links, files or queries that Claude cited to see how it reached its answer. If the result needs adjusting, Claude's progress checklist shows what it actually did.